Writing instructions for a podcast-publishing tool, a developer explains to Claude what a podcast is, what an episode summary does, and why titles matter. His company's actual rules for show notes appear only near the bottom.

These instructions form an Agent Skill, whose main file is `SKILL.md`. The default assumption for Skill authors is that Claude is already very smart, so a Skill should add only context that Claude does not have. He can challenge each piece of information with three questions:

* "Does Claude really need this explanation?"
* "Can I assume Claude has this information?"
* "Does this paragraph justify its token cost?"

The definition of a podcast fails these questions and can go. His company's own show-note layout passes, since it is specific to his product. The trimming matters because a loaded `SKILL.md` competes for context with the conversation history.